The metrics-review skill in Anthropic's product-management plugin advises setting alerts for metrics that require immediate attention, and it describes three kinds. Threshold alerts fire when a metric drops below or rises above a critical threshold, for example error rate > 1% or conversion < 5%. Trend alerts respond to a sustained decline over multiple days or weeks. Anomaly alerts respond when a metric deviates significantly from its expected range.